The operations lead at a catering company keeps suppliers' phone numbers in Zoom Phone, although the suppliers are not employees. A bakery has changed its number and a florist has closed, and she asks her developer to script the upkeep.

The Zoom Phone API has five External Contacts operations for this, as listed in the Phone reference of the partner-built Zoom plugin in anthropics/knowledge-work-plugins:

```
GET    /phone/external_contacts                       listExternalContacts
POST   /phone/external_contacts                       addExternalContact
GET    /phone/external_contacts/{externalContactId}   getAExternalContact
PATCH  /phone/external_contacts/{externalContactId}   updateExternalContact
DELETE /phone/external_contacts/{externalContactId}   deleteAExternalContact
```

The developer updates the bakery's entry with PATCH and removes the florist's with DELETE, each addressed by its `externalContactId`. New suppliers are added with POST on the collection path. Two operation IDs carry an extra "A": `getAExternalContact` and `deleteAExternalContact`. The update operation, `updateExternalContact`, has no such letter.